The morning after Lena switched off on-laptop coding sessions for her data engineering group, the tickets arrived: people opened Code in Claude Desktop on 3P (third-party) and could not begin any session at all.

She had set the managed key `disableDesktopLocalSessions`, which turns off Code sessions that run on the device, but not `sshHostAllowlist`, which turns on SSH sessions for the hosts it names. While that list allows no host, Code has nowhere to start a session. The two keys belong together:

```json
{
  "disableDesktopLocalSessions": true,
  "sshHostAllowlist": ["etl01.corp.example.com"]
}
```

One engineer tried connecting back to his own laptop. SSH to `localhost` counts as local, so that is off too. Other names for the same device are blocked only by leaving them out of `sshHostAllowlist`, so Lena lists exact servers and avoids `*`, which allows any host.